**Claude retried a tool call in auto mode and it got denied a second time for hook-changed input. What now?**

The retry is expected. When Claude Code's auto mode denies a call with `a hook changed this call's input after the model wrote it`, the message itself tells Claude to send the call one more time exactly as recorded.

A second denial tells you the hook rewrites the input on every attempt. You have two ways out. One is to turn off the mod or hook that's changing the input; it could be a mod's `tool.call` or `turn.step` hook, or a `PreToolUse` settings hook. The other is to leave auto mode and approve the call yourself.